**I'm new here and heard Claude agents can "dream" to clean up their memory. Is that generally available, and which API is it part of?**

It is not generally available: dreams are in research preview, and only on select models. They are offered on the Claude API through the Managed Agents API. A dream is an asynchronous job that takes an agent's existing memory store and past session transcripts, then produces a new store with duplicates merged, stale entries replaced and new insights surfaced.

You can request access at https://claude.com/form/claude-managed-agents. Before building, confirm that your model is among the supported ones, such as Claude Opus 5.6, Claude Sonnet 5.6 or Claude Haiku 5.5.